**Q: tres-report-analyzer: what counts as a "red flag" vs. a "key metric"?**

These are the first two categories in the findings summary that the tres-report-analyzer skill, from the TRES Finance plugin for Claude Code, asks Claude to write about a TRES report export in XLSX format. Four things qualify as red flags: failed checks, large discrepancies, missing data and failed syncs. Key metrics are what the skill calls "the headline numbers," and it lists total value, count and gains/losses as examples. A failed sync therefore belongs under red flags, while the total value shown in a report belongs under key metrics. Red flags are listed first and appear only if the report has any.